**System design interview: an email agent that edits records (Claude Managed Agents, beta)**

**Prompt.** "An agent reads supplier emails, checks web pages, and updates records using `bash` and a credential. How would you secure it?"

**A strong answer starts with the pairings.** Emails and web pages are untrusted input, meaning text that people outside the team can write. Two combinations stand out:

- *Emails plus `bash` with a credential.* Replace `bash` with a custom tool that does one thing. If `bash` cannot go, set `always_ask` so each call is approved.
- *Webpages or search results plus the power to write files or change records.* Turn the web tools off, or limit them to sites you operate or trust.

**It then picks one of three recommended designs.**

1. Split reading from acting. One multiagent session holds three agents: a lead that hands out tasks, a fetcher that reads the web, and a writer that changes files or records.
2. Give the agent one narrow custom tool, which your application runs. The application checks the input and holds the credential.
3. Put `always_ask` on the powerful tool so that a person approves every call.

**Follow-up: "Show me the second design in practice."** A support agent that reads customer tickets uses it rather than the split. Its only path to the order API is a custom tool named `lookup_order`, which takes a required string `order_id` and returns the status, the items and the delivery date. The application keeps the API key and confirms that the order belongs to the ticket's sender.

**Follow-up: "Does that tool need approval?"** It stays on `always_allow`, because it only reads and the application checks its calls.